**Q: I just finished my first client interview and the claude-for-legal legal-clinic plugin gave me a summary. What am I supposed to double-check before I start analyzing?**

Look at the checklist headed Verification prompts for the student in the summary from `/legal-clinic:client-intake`. It asks for three kinds of checks before analysis. First, confirm the specific facts that the intake relies on, either with the client or against documents. Second, confirm each deadline date from the actual notice or court document, not from the client's memory. Third, treat any legal conclusion in the summary as a starting hypothesis and research it before you rely on it. The prompts appear as checkboxes near the end of the summary.